**Q: Is the Darwinbox connection for Claude only about leave and attendance, or does it reach other parts of the HR system?**

It reaches well beyond those two areas. According to its Claude marketplace listing, Darwinbox's MCP server gives Claude "secure, permission-aware access" to the Darwinbox HR platform across nine areas: Leave, Attendance, Recruitment, Onboarding, Expenses, Helpdesk, Performance, Talent and Payroll self-service. Permission-aware here means that actions run as the signed-in user with their existing Darwinbox role permissions. The tools any particular person gets also depend on the modules and tool visibility settings their organization has enabled for them, so someone may not see tools for all nine areas.